`claude-haiku-5-5` is a value of the `model` body parameter in the Claude Messages API (`POST /v1/messages`), described as the fastest model for high-volume, real-time tasks. Two more Haiku identifiers are accepted by the same parameter: `claude-haiku-4-5` and `claude-haiku-4-5-20251001`. The request below names Haiku 5.5 as the model that completes the prompt.

```json
{
  "model": "claude-haiku-5-5",
  "max_tokens": 256,
  "messages": [{"role": "user", "content": "Hello, Claude"}]
}
```